**We run our server with a few non-default options switched on. If I apply the gates from the Claude Security plugin's Default Attack Surface Reduction stage, those setups are covered too, right?**

No. The Default Attack Surface Reduction method in the plugin's attack-surface-analysis skill covers only the attack surface of the default configuration. It looks for code that a default configuration leaves reachable but no default functionality uses, and designs gates, which are patches that cut off that reachability without changing default behavior. The skill states the limit directly: "Non-default but insecure configurations are also routinely exploited; gating the default attack surface does not address those." Whatever your non-default options expose falls outside what this method handles.